**https://claude.ai/admin-settings and Enterprise admin removal**

The page at https://claude.ai/admin-settings holds the claude.ai organization settings, and it is where an admin gets removed from a Claude Enterprise organization. The Admin API isn't an alternative for this step. Claude Enterprise organizations can call its members and invites endpoints with an Enterprise Admin API key, but removing an admin isn't something the API does for them.